A maintainer of an open-source charting library wants an agent to fix small bugs overnight and leave each fix ready for review. She built it on Claude Managed Agents, where Anthropic hosts the agent loop and runs the agent's tools in a sandbox. The repository is attached as a `github_repository` mount. The agent edits the code, but no pull request ever appears.

The mount is filesystem-only: it gives the agent the files and provides no way to create a pull request. That step needs the GitHub MCP server, declared on the agent in addition to the mount. With both in place, the work has three steps:

1. Edit the files in the mount.
2. Push the branch with the `bash` tool.
3. Open the pull request with the GitHub MCP server's `create_pull_request` tool.